Logs from a refactoring agent for an e-commerce backend show that it rarely asks its stronger reviewer model for help, and the timing is erratic when it does.

That matches a known tendency of the Claude advisor tool (beta, type `advisor_20260301`, header `advisor-tool-2026-03-01`): without system-prompt steering, the executor model under-calls the advisor model in some domains, coding in particular. For consistent timing and around two to three calls per coding task, Anthropic suggests two blocks for the executor's system prompt.

The timing block comes first. It includes the instruction "Call advisor BEFORE substantive work" and also calls for consulting when stuck, when changing approach and at completion. The advice-handling block follows directly and opens with "Give the advice serious weight." Both are prepended to the system prompt, ahead of any other sentence that mentions the advisor.